**Work-product headers in the litigation-legal plugin**

In the litigation-legal plugin (anthropics/claude-for-legal), the work-product header is set by the "Who's using this?" answer given during the cold-start interview, the plugin's setup skill. That header appears on every matter briefing, chronology, privilege log and demand draft. When the day-to-day user is a lawyer, outputs get the privilege header. When the user is a non-lawyer, outputs get the "research notes, review with counsel" header instead.